**Post-incident review (illustrative): a Google Cloud project linked to the wrong organization**

*Summary.* A tutoring company runs Claude through Claude Models on Google Cloud (Google managed). Its user profiles, one per end customer, live in the Claude API organization that serves those customers. During a launch, an engineer linked the new Google Cloud project to the company's separate internal-usage organization by mistake.

*Why nobody noticed.* The launch check consisted of sending a request with a customer's ID in the `anthropic-user-profile-id` header and watching it succeed. On this platform, as on Amazon Bedrock, success gives no confirmation that the ID matched one of your user profiles, so the check could not establish that the setup was right.

*The attempted repair.* After spotting the error, the engineer opened the Verification Portal for the correct organization and tried to link the project there. The portal refused, because the project already belonged to another organization's links. An AWS account in the same position would have been refused too. Unlinking was also unavailable, since customers can't unlink an account or project themselves.

*Resolution.* The company contacted its Anthropic account team, which is the route for moving a linked account or project to a different organization. The same team handles requests to link more accounts or projects than the portal's limit permits.

*Changes adopted.*

1. A second person confirms the target organization before any link is made.
2. A project sends user profile IDs only after it is linked to the organization that creates the user profiles, and after the account team has been told about it. Any future Amazon Bedrock traffic follows the matching rule for AWS accounts.
3. Services send only IDs that the company recorded when it created the user profile.
4. A successful response is no longer accepted as evidence of correct attribution.